`max_jwt_lifetime_seconds` is an optional number on the `anthropic_federation_issuer` resource of the Anthropic Terraform provider. It caps the spread between the `iat` and `exp` claims of assertions from that issuer. Accepted values run from 1 to 176400 seconds, which is up to 49 hours, and the default is 3600 (1 hour). Every assertion must carry both claims; one with a missing `iat` is rejected.

```terraform
resource "anthropic_federation_issuer" "example_federation_issuer" {
  issuer_url               = "https://token.actions.githubusercontent.com"
  name                     = "github-actions"
  max_jwt_lifetime_seconds = 3600
}
```